`mcpTools()` in TypeScript, `mcp.NewBetaTools()` in Go, and `async_mcp_tool()` in Python convert a Model Context Protocol (MCP) server's tools for a Claude Managed Agents (beta) self-hosted sandbox worker. The converted tools are registered next to the built-in toolset, which each SDK also names differently: `betaAgentToolset20260401()` in TypeScript, `agenttoolset.BetaAgentToolset20260401()` in Go, and `beta_agent_toolset_20260401()` in Python. The Python version reads:

```python
mcp_tools = [async_mcp_tool(tool, mcp_session) for tool in listed.tools]
tools = lambda env: [*beta_agent_toolset_20260401(env), *mcp_tools]
```

Here `listed` is the result of `mcp_session.list_tools()`.